Agentic coding tools turned into table stakes for engineers over the course of a year and acted as a force multiplier for organizations of every size, in Anthropic's assessment. Claude Code is the example Anthropic gives of such a tool. The period in question is the year preceding the writing of the guide in which this claim appears, "Scaling Agentic Coding Across Your Organization," which Anthropic addressed to technical leaders.